The Claude Team plan has no auto-delete: conversations remain in the organization's account until the staff member deletes them. The Claude Enterprise plan adds a second way for conversations to be removed. On Enterprise, a conversation stays until the staff member deletes it or until the organization's retention period removes it.